**RBAC Group member endpoints (Claude API, beta)**

List RBAC Group Members, Add RBAC Group Member and Remove RBAC Group Member are the Claude API's beta endpoints for membership of an RBAC (role-based access control) Group. Listing and adding share the `/members` path, using `GET` and `POST` respectively. Removing a User takes `DELETE` with the `user_id` appended. Membership of groups provisioned by an identity provider (source type `"scim"`) cannot be modified via the API.

```http
GET /v1/organizations/rbac_groups/{rbac_group_id}/members
POST /v1/organizations/rbac_groups/{rbac_group_id}/members
DELETE /v1/organizations/rbac_groups/{rbac_group_id}/members/{user_id}
```